**Fetching an eligibility list file with a gcloud access token**

When an approved platform works through a Google Cloud project, it authenticates with the token printed by `gcloud auth application-default print-access-token` and names its project in `$ANTHROPIC_GOOGLE_CLOUD_PROJECT`:

```bash
curl https://claude.googleapis.com/v1/projects/$ANTHROPIC_GOOGLE_CLOUD_PROJECT/locations/global/claudeOrganization/invoke/v1/user_profiles/eligibility_lists/$ELIGIBILITY_LIST_ID/content \
    -H 'anthropic-version: 2026-10-21' \
    -H 'anthropic-beta: platform-efs-attestation-2026-11-05' \
    -H "Authorization: Bearer $(gcloud auth application-default print-access-token)"
```

The request retrieves the file of one eligibility list version and sends the mandatory `anthropic-beta` value. It is the Google Cloud (Anthropic managed) form of the Claude API's beta Download Eligibility List endpoint.